# Worked example: auditing saved SSH keys after Claude Desktop refuses a host

Alice reaches `devbox` through the jump host `bastion.example.com`. Claude Desktop refuses the host key, the key that a machine presents when an SSH connection opens, and offers her no button, command or setting. She tries `ssh devbox` in a terminal on her computer, ready to note which machine any message names, since the refused key could be the jump host's.

`ssh` says nothing about a key and prompts for a password. Alice types nothing there and reruns the command with two options added:

```bash
ssh -v -S none devbox
```

Again she enters no password. In the output, a `Server host key:` line gives a fingerprint, and the next `Host '<name>' is known` line tells her whose it is. She compares each fingerprint with that machine's own. The jump host has no `Server host key:` line, so she queries it separately:

```bash
ssh -v -S none bastion.example.com
```

Two outcomes are possible.

**Every fingerprint matches.** Alice retries the connection in Desktop, and she gets Desktop's logs if it refuses the key once more.

**One fingerprint differs, or she can't check it.** She doesn't connect again, and she removes the saved key. Under `Host '<name>' is known`, the line `Found key in <file>:<line>` names the file that holds it. She fills both values into this command:

```bash
ssh-keygen -R "<name>" -f <file>
```

If she keeps host keys in more than one file, she removes the key from each of them. For a file that she can't change, she tells whoever manages her computer.